A robotics engineer adding live video to a remote inspection tool has her libraries linked and an empty `main.cpp`. She needs the first lines that bring the video library up before anything can join a session.

The Zoom plugin's `video-sdk/linux` skill (Anthropic's knowledge-work-plugins repository) gives this initialization pattern for the Zoom Video SDK for Linux:

```cpp
#include "zoom_video_sdk_api.h"
#include "zoom_video_sdk_interface.h"
#include "zoom_video_sdk_delegate_interface.h"

USING_ZOOM_VIDEO_SDK_NAMESPACE

IZoomVideoSDK* video_sdk_obj = CreateZoomVideoSDKObj();

ZoomVideoSDKInitParams init_params;
init_params.domain = "https://zoom.us";
init_params.enableLog = true;
init_params.logFilePrefix = "my_bot";
init_params.videoRawDataMemoryMode = ZoomVideoSDKRawDataMemoryModeHeap;
init_params.shareRawDataMemoryMode = ZoomVideoSDKRawDataMemoryModeHeap;
init_params.audioRawDataMemoryMode = ZoomVideoSDKRawDataMemoryModeHeap;
init_params.enableIndirectRawdata = false;

ZoomVideoSDKErrors err = video_sdk_obj->initialize(init_params);
```

`CreateZoomVideoSDKObj()` creates the `IZoomVideoSDK*` object. The `ZoomVideoSDKInitParams` set the domain to `"https://zoom.us"`, turn logging on with a file prefix, put the video, share and audio raw data memory modes on `ZoomVideoSDKRawDataMemoryModeHeap`, and set `enableIndirectRawdata` to false. Calling `initialize(init_params)` returns a `ZoomVideoSDKErrors` value, which she has in `err`.